**A cloud session can't reach the browser and you have several organizations**

For a user with membership in more than one organization, the browser extension has to be signed in to the same organization as the Claude Code cloud session. Version 2.1.293, dated October 7, 2026, made the message shown on a failed browser connection state this requirement and tell the user how to switch. The message in question belongs to Claude in Chrome.